**CrowdSec skill for Claude: detection, version check and routing**

The CrowdSec skill for Claude does three things on its own, according to its listing in the Claude marketplace. It automatically detects the user's environment. It verifies that the user is running an up-to-date version of CrowdSec from the official repository. It also routes each request to the right operational workflow. The environments that the skill supports are bare-metal/systemd, Docker and Kubernetes.